**How to set identity and data boundaries for Claude Cowork**

These steps follow the controls that Anthropic Deputy CISO Jason Clinton lays out in "Zero risk isn't the job: a CISO's guide to agentic AI."

1. **Know the surface.** Claude Cowork has two parts. An execution environment, possibly remote, handles orchestration, MCP calls and outbound network requests. A local bridge provides file and screen access. Local file access, browser use and computer use reach the local machine directly, so they still require the desktop app.

2. **Tie identity to the IdP.** Clinton says an agent's identity has to be issued and revoked in the identity provider (IdP) where the organization already handles everything else, and that existing groups should be the unit of policy. Use SAML or OIDC for sign-in and SCIM for provisioning. On an Enterprise plan, use custom roles to scope capability by group.

3. **Choose connectors deliberately.** Connectors (MCPs) let the agent reach other systems, and each passes two gates. An admin enables it org-wide, and then each user individually authorizes their own account. Turning a connector on also decides which data the agent can reach.

4. **Map groups to roles.** With the per-role connector control, enabling a connector makes it available to everyone in that role. IdP groups can be assigned to roles.

5. **Respect the corporate/production data boundary.** Keep connectors on the corporate side. If they access information from untrusted sources, require human review for any destructive or one-way decision. Clinton's example is a personal email agent that takes web search results as input: a good default lets it create drafts only and never send externally, automatically, without human review.

6. **Route any crossing through data controls.** Data that must cross the boundary should go through DLP (data loss prevention) or DSPM (data security posture management) controls.